A deal-support lawyer at a machine-parts maker has found that a customer's draft contains no limit on liability at all. She must brief senior counsel by afternoon and wants the write-up to answer the obvious questions before they are asked.

Uncapped liability is one of the RED (Escalate) examples in the `/review-contract` skill, from the Legal plugin in Anthropic's knowledge-work-plugins repository. RED marks clauses that need senior counsel, outside counsel or business decision-maker involvement. For each RED deviation, the skill tells Claude to explain the specific risk that makes it a RED flag, describe what the standard market position looks like and provide market-standard alternative language, estimate the business impact and potential exposure, and recommend an escalation path. She runs the skill with this invocation:

```
/review-contract <contract file or URL>
```

The analysis is not legal advice and should be reviewed by qualified legal professionals before anyone relies on it.